Seat assignment is automatic when the Admin API creates an invite for a Claude Enterprise organization whose plan draws members from a finite pool of purchased seats. The seat is taken from the lowest tier that still has availability. Callers have no way to steer that choice in the request, as the create-invite endpoint takes neither a seat parameter nor a tier parameter.